Choosing how a SPIFFE workload hands its JWT-SVID identity token to the Anthropic SDK depends on language and on whether you want a helper process. For minimal code and support in any SDK language, have spiffe-helper maintain a fresh token in a file. To drop spiffe-helper, the application must fetch tokens itself through a SPIFFE Workload API client library, such as the mature py-spiffe for Python or go-spiffe for Go. This second option for Claude API authentication is called a token provider, and it is unavailable in Java.